**Q: What order do the appends go in after each Claude response, when a silence reminder might be due?**

**A:** Assistant content first, tool results second, reminder last. Exit before the results if Claude stopped for any reason other than tool use. In Python, inside the loop:

```python
messages.append({"role": "assistant", "content": response.content})
# build results from tool_use blocks; set spoke
if response.stop_reason != "tool_use":
    break
messages.append({"role": "user", "content": results})
# reset or increase quiet_steps
if quiet_steps >= QUIET_LIMIT and reminders < MAX_REMINDERS:
    messages.append(
        {"role": "system", "content": REMINDER, "clear_at": "next_user_message"}
    )
    quiet_steps = 0
    reminders += 1
```

`results` holds the `tool_result` blocks, and `REMINDER` is your request for an update. The system entry is turn-scoped (beta `mid-conversation-system-clear-at-2026-08-21`), so it lasts until the next user message. Anthropic's `claude-opus-5-6` example sets `QUIET_LIMIT = 5` and `MAX_REMINDERS = 3`.